An operations team is building a dashboard for a data-pipeline agent. They want separate charts for how much old reasoning and how much old tool output gets dropped from each request, and need the exact field names to parse.

With context editing on the Claude API (beta, header `context-management-2025-06-27`), which clears selected history server-side, the response lists applied edits under `context_management.applied_edits`. The fields depend on the strategy. Thinking block clearing, `clear_thinking_20251015`, reports `cleared_thinking_turns`. Tool result clearing, `clear_tool_uses_20250919`, reports `cleared_tool_uses`. Both also report `cleared_input_tokens`.

```json
{
  "context_management": {
    "applied_edits": [
      {
        "type": "clear_thinking_20251015",
        "cleared_thinking_turns": 3,
        "cleared_input_tokens": 15000
      },
      {
        "type": "clear_tool_uses_20250919",
        "cleared_tool_uses": 8,
        "cleared_input_tokens": 50000
      }
    ]
  }
}
```

The parser should branch on `type` to pick the right count field, then read `cleared_input_tokens` from either kind of entry. In this excerpt, thinking clearing freed 15,000 tokens and tool result clearing freed 50,000.